Can an automated system at Anthropic ever cause an Access Transparency event on Claude Platform? In one case it can. Serving a model, running safety classifiers and detecting abuse leave no `anthropic_access` activity, since that type is reserved for human views by Anthropic personnel. When automated processing initiates preservation of content, however, a preservation record is generated. That record, tied to CMEK (customer-managed encryption key) content preservation, is named `cmek_preserve`.